A product manager planning an internal meeting archive asks what kinds of files a recorded call can produce, so that the team can decide which ones to keep.

The Recording & Transcription guide in the Zoom plugin for Claude lists six file types for Zoom cloud recordings, each with its extension:

- MP4 (.mp4): video recording
- M4A (.m4a): audio-only recording
- CHAT (.txt): chat messages
- TRANSCRIPT (.json): transcript with timestamps
- VTT (.vtt): WebVTT captions file
- TIMELINE (.json): meeting timeline events

TRANSCRIPT and TIMELINE share the .json extension, so the extension alone does not tell them apart. The guide's code selects files by the `file_type` field of each entry in `recording_files`, the list included in the `recording.completed` webhook payload, with checks such as `file.file_type === 'MP4'`.